**Sample rules are not compliance guidance**

Anyone tempted to copy a sample advertising rule into real use should know that the policies, brands and images behind it are invented and reflect no actual requirements. They exist to show one codebase handling three kinds of content: ad creatives for a fictional media network called Northwind (the main worked example), marketplace listings and community content. This synthetic material belongs to "Content policy enforcement with Claude", the Claude Cookbook's moderation notebook, which warns against treating it as compliance guidance.